**Q: Need to change one line of the system prompt in Claude Managed Agents. My plan was to call `agents->create` again from PHP. Better way?**

Use `update` on the agent you already have. Agents are persistent and meant to be created once, then referenced by ID. In the PHP SDK, give `$client->beta->agents->update()` the agent's ID as the first argument, its version as `version:`, and the fields you want to change:

```php
$updatedAgent = $client->beta->agents->update(
    $agent->id,
    version: $agent->version,
    system: 'You are a helpful coding agent. Explain each change you make.',
);
echo "New version: {$updatedAgent->version}\n";
```

Because an agent is immutable per version, an update that changes it produces a new version. Read that number from the `version` property of the returned object.